Claude Sonnet 5 uses a new tokenizer, the component that splits text into the tokens a model counts and processes. Anthropic says it produces about 30% more tokens for the same text. The figure is approximate, and Anthropic included it in the changelog's list of points for developers who are migrating from Claude Sonnet 4.6 to Claude Sonnet 5.